A bench scientist new to command-line analysis has downloaded the reads for a published yeast experiment and is unsure what to type next, or which reference genome belongs with the data.

Running the `samplesheet` command of `sra_geo_fetch.py`, part of the nextflow-development skill in Anthropic's bio-research plugin, produces three things. It writes the samplesheet, the CSV input for an nf-core pipeline, in the format the target pipeline requires. It displays a suggested genome reference. It also shows a suggested nf-core command.

```bash
python scripts/sra_geo_fetch.py samplesheet GSE110004 \
    --fastq-dir ./fastq \
    -o samplesheet.csv
```

The suggested command in the skill's example output looks like this:

```
Suggested command:
   nextflow run nf-core/rnaseq \
       --input samplesheet.csv \
       --outdir results \
       --genome R64-1-1 \
       -profile docker
```

These are suggestions, and the skill's guide asks her to review the pipeline and genome before running them.